**I've been in one Claude Code session all afternoon. If I submit TRES plugin feedback now, does the entire session history go with it?**

No. The `tres-request-skill-update` skill in the TRES Finance plugin limits the `conversation` argument of `save_ai_conversation_feedback` to the last 30 exchanges in Claude's context window, where an exchange is a user and assistant pair. It explicitly excludes the entire session history, and each message goes through a redaction pass first. The excerpt uses this format:

```
USER: <text, redacted>

ASSISTANT: <text, redacted>

TOOL_CALL: <tool_name>(arg1=value1, arg2=value2)
TOOL_RESULT: <one-line summary of the result>
```

Tool calls appear with their names and arguments, while each tool result is reduced to a one-line summary.